**Q: I heard Claude Security runs on Mythos. So the chat inside a project lets me talk to Mythos directly, right?**

Not quite: scans and chat get their models separately. Scans in Claude Security (in beta on Enterprise plans) are powered by a Claude Mythos model, but users receive the findings without direct access to that model. Each project's chat with Claude uses a model that your team picks from the ones your organization allows.

Mythos also doesn't necessarily handle every step behind the scenes. Certain subcomponents of Claude Security may use other models when Mythos-class reasoning isn't required. Enumerating a project directory is one example of such a task.